**Picking genes when a screen costs $20,000 or more**

Because a single focused screen can run upwards of $20,000, labs test only a limited list of genes, typically compiled from the literature into a spreadsheet entry by entry. One university lab studying primary cilia, the antenna-like structures on cells, handed Claude the target and asked what to study. Its setup went beyond a chat, since Claude drew on a map of relationships between molecules. No verdict existed at the time of Anthropic's write-up, as the comparison with the spreadsheet was still underway. Claude Academy's beta course AI Fluency for Scientists uses this case.